An operations lead at a small architecture firm wants Claude to remember things between sessions. He also wants help with several Notion chores: writing up discussions, preparing for meetings, pulling research together and breaking specs into tasks. His question is whether one addition to Claude can cover the whole list.

The Notion Memory plugin in the Claude marketplace includes five skills. One is its own, notion-memory. The others are what the plugin's listing calls "the 4 official Anthropic Notion skills": knowledge-capture, meeting-intelligence, research-documentation and spec-to-implementation. In the list of what is included, they appear with a prefix, as notion-knowledge-capture, notion-meeting-intelligence, notion-research-documentation and notion-spec-to-implementation. Because the four are bundled in, the "Add to Claude" link on the Notion Memory page brings long-term memory via Notion together with one skill for each chore on his list.